**Q: I ran our organization's data export expecting to see Claude's Slack conversations, and they're missing. Did the export break?**

No, that's expected. Claude Tag session transcripts, the records of Claude's work in Slack threads, channels, and direct messages, aren't included in an organization's data exports. Claude Tag memory, the notes Claude saves, isn't included either.

For transcripts there is another route on the Enterprise plan. If your organization has the Compliance API enabled, you can list Claude Tag sessions and read their transcripts through that API. Both conditions apply: the Enterprise plan and the Compliance API turned on.